**Q: Deployment options for Claude for Financial Services?**

Anthropic describes three main ways to deploy Claude for Financial Services. The first is ready-made apps, such as Claude Enterprise and Claude for Microsoft 365. The second is Claude Code, Anthropic's coding agent that works in the terminal, which is meant for engineering teams and includes updating legacy systems among its uses. The third is the API, for firms that want to build Claude into their own trading, risk, KYC (know your customer), and underwriting systems. Anthropic gives agents that prepare KYC and underwriting work for a team's review as one example of what firms can build on its platform.